An instructor preparing a genomics practical wants each student group to reanalyze public data from a different model organism: flies, worms, fish or a plant. Her handout should state the reference genome each group can expect to be offered.

The nextflow-development skill in Anthropic's bio-research plugin auto-suggests a genome from a GEO study's organism, and its table of common organisms covers all four. The fruit fly, Drosophila melanogaster, maps to BDGP6. Caenorhabditis elegans maps to WBcel235. Zebrafish, Danio rerio, maps to GRCz11, and Arabidopsis thaliana maps to TAIR10. Students see the suggestion when they fetch a study's metadata, since the output includes the organism with its auto-suggested genome:

```bash
python scripts/sra_geo_fetch.py info <GEO_ID>
```

The complete organism list is in `scripts/config/genomes.yaml`.